The highest effort setting is not automatically the right one for Claude Opus 4.8. Most coding and agentic work is best served one step below the top of the effort parameter (the control over intelligence versus token spend), at extra high, written `xhigh`. The top level, `max`, is something to test when a task demands a great deal of intelligence. Some use cases improve with it, but the extra tokens may pay off less and less, and the model can sometimes overthink.